**Reference: SDK spellings and typing for Managed Agents tool settings**

Several fields of Claude Managed Agents (beta) change spelling by SDK language.

| Field | Java, PHP | C#, Go |
| --- | --- | --- |
| `permission_policy` | `permissionPolicy` | `PermissionPolicy` |
| `predefined_agents` | `predefinedAgents` | `PredefinedAgents` |

C# and Go also capitalize `Configs`, `Name`, `Type`, `Tools`, `Subagents` and `Workflows`.

**`configs`.** This array of the `agent_toolset_20260401` toolset adjusts individual built-in tools. Each SDK models an entry as a union that has one member for every built-in tool, with `type` as the discriminator. Where an SDK expects typed values instead of plain dictionaries or hashes, the array's element type is that union, and an entry is constructed from the member type for its tool.

**`type`.** Sending it is optional, since the server infers it from `name`, and responses always carry it. The union typing leaves the serialized JSON unchanged. Both entries below are valid, as is any entry limited to `name`, `enabled` and `permission_policy`:

```json
{ "name": "bash", "enabled": true }
```

```json
{ "type": "bash", "name": "bash", "enabled": true }
```

**`permission_policy`.** On a custom tool (one that your code executes), the value `{"type": "auto"}` asks the server to check each call. Your code then runs only the allowed calls.

**`predefined_agents`.** This list appears under both `subagents` and `workflows`. Creating a session returns a 400 error when an agent in either list has a custom tool whose name begins with `ant__`. The same error occurs when the session's own agent, after any overrides, has such a tool. Existing sessions are unaffected.